When an application moves from a model earlier than Claude 4.7 to a Claude 4.7 or later model, or to Claude Mythos Preview, identical text yields roughly 30 percent more tokens. That percentage is approximate and shifts with content and workload shape, so old measurements should be replaced by fresh ones from `messages/count_tokens` on the intended model. The cause of the change is the newer tokenizer that these models use.